**Can I delete this `betas` line?**

*Cleaning up a teammate's code. We already call `client.beta.files.list`, so the `betas` array looks redundant to me:*

```ts
client.beta.files.list({
  scope_id: session.id,
  betas: ["managed-agents-2026-04-01"],
});
```

Leave it in. `scope_id` narrows a Files API listing to one Claude Managed Agents session, and that filter requires the `managed-agents-2026-04-01` beta header. The `client.beta.files` namespace does not add the header for you, so the explicit `betas` entry is what sends it.

While you're in there, check the package version. `scope_id` is typed in `@anthropic-ai/sdk` 0.88.0 and later, and in the Python `anthropic` package 0.92.0 and later. Older releases don't type the parameter.